A compliance analyst has an idea for an automated rule to flag unusual claims and wants to know the first two tests it must meet before anyone considers it seriously.

The fraud-detection skill in Anthropic's anthropics/healthcare repository sets five scrutiny gates for a proposed deterministic detector, and the first two concern the rule's form and its grounding. Gate 1 is determinism: the pattern must be expressible as a SQL predicate over the claims corpus and reference tables, with no LLM needed to fire. Gate 2 is citation: the detector must name a public rule or table that the finding traces to, such as NCCI, CFR, state policy or a fee schedule.

So the analyst should be able to write the idea as a query condition and point to the published rule behind it. Passing these two isn't enough alone; PROPOSE-DETECTORS.md requires all five gates.